Attaching a label such as a cost code to a new Claude project is possible on the Enterprise plan for the member who created that project, subject to some limits. When a project is upgraded to the redesigned kind after November 30, its labels are retained. Anthropic calls these labels project tags, and the feature is in beta.